# Bug report template for unexpected agent behavior in Managed Agents

Copy this template when a Claude Managed Agents session does something surprising. Most of the evidence comes from the session viewer in the Claude Console, so both the reporter and the reader need the Developer or Admin role.

**1. Platform.** State whether the session ran on the Claude API or on Claude Platform on AWS. Managed Agents is in beta on both, under the header `managed-agents-2026-04-01`.

**2. Link to the moment.** Paste the session URL with this suffix, replacing the placeholder with the ID of the event in question:

```text
?event={event_id}
```

The session then opens at that event.

**3. What the agent did.** Summarize the relevant part of the transcript, which arranges the conversation by model request and includes thinking, message text, and tool calls with inputs and results. Filter the events to find what matters, then copy or download them as JSON and attach the result.

**4. What the agent had available.** From the Resources tab of the Inspector side panel, record the mounted files, repositories and memory stores with their container paths, plus the skills attached to the session's agents. If a memory store is involved, note the memories it holds and the changes this session made.

**5. What the agent wrote.** List the files under `/mnt/session/outputs`, which the same tab shows.

**6. Notes from a repeat run.** If you run the task again, this `ant` CLI command follows the session in your terminal or opens the Console viewer:

```bash
ant beta:sessions connect
```